Identity or business verification on Claude can fail for a number of reasons. The photo may be blurry, the document may be unreadable, or the ID may be expired. An incorrect business registration number, one of the details supplied when verifying on behalf of an organization, can also cause a failure. A technical issue is another possible cause.